**What the `/hello` command does**

`/hello` is the command defined by `commands/hello.md` in the `hello-world` sample plugin, from the plugin-structure skill's minimal plugin example in Anthropic's plugin-dev plugin. Its instructions tell Claude to output a fixed greeting and to include the current timestamp, which shows that the command executed successfully. Once the plugin is installed, the user starts `claude` and types `/hello`. The example shows this session:

```
$ claude
> /hello
Hello! This is a simple command from the hello-world plugin.

Use this as a starting point for building more complex plugins.

Executed at: 2025-01-15 14:30:22 UTC
```